Claude Code gained two cache improvements aimed at longer-running and delegated sessions, according to Anthropic. Developers who use API keys or cloud providers can now set a one-hour cache lifetime, an option subscribers already had. Forked subagents, which branch off from a parent session to handle delegated work, start from the parent's cache instead of paying for the same context a second time.